**Set up organizations**, shown next to **You're approved** on the Enterprise Frontier Safeguards (EFS, in beta) application page in Anthropic's Verification Portal, marks an approval in which the EFS terms aren't open to the company. A company that applied from a vendor's link still has a route to the data retention exemption, provided Legacy zero data retention (Legacy ZDR) applies. To pursue EFS itself, the company clicks **Contact support**.